**I'm a patent attorney. Has anyone evaluated Claude on our kind of material, such as chemical structures and technical diagrams?**

Solve Intelligence has. The company said it benchmarks every frontier model on what it considers the hardest parts of patent work: multi-step reasoning over long technical documents, chemical structure recognition and complex diagram interpretation. In its statement on Anthropic's Claude for legal teams page, it called Claude Opus 4.7 "a clear step up," and said the model is how it keeps raising the bar across drafting, prosecution, search and litigation-grade claim charting. The assessment is Solve Intelligence's own, and the statement gives no score.